Latest is an opt-in release channel for Claude Desktop, announced by Anthropic in the Claude changelog on November 17, 2026. A release channel decides which stream of app builds a computer receives. Users who choose Latest get builds more frequently, and fixes and improvements reach them sooner than they reach users on the Stable channel. Anthropic warns that Latest builds can be less reliable.